Ken knows that his organization's billing account in Claude for Government has credits, yet every request from his engineers on a self-managed seat tier is being refused. As organization owner, he goes looking for a limit that he can loosen.

The **Readiness** page, reached from **Settings > Readiness** in the organization admin portal, shows **Raise the organization's spend cap** as unfinished. A tenant administrator has set a spend cap on Ken's organization, and the cap is too low to cover a request. Every request from a user on a self-managed tier is refused until that cap is either raised or cleared. Ken can't make the change, since only a tenant administrator can change caps. He asks his tenant administrator, who can clear steps that wait on them from the tenant Readiness page, where every organization's checklist appears.